The prefix `sk-ant-admin01-...` identifies an Admin API key, and `sk-ant-api01-...` identifies a Compliance Access Key. Both key types can call the Compliance API endpoints at `/v1/compliance/*`. A third prefix, `sk-ant-api03-...`, belongs to a regular Claude API key, which authenticates calls to Claude models on the Claude API and not calls to those endpoints. Claude Platform on AWS and Claude Models on Google Cloud (Anthropic managed) work differently, because callers there use the platform's credentials instead of a key.